**Q: Our service drafts product descriptions with the Claude API, streams them, and stores whatever text has accumulated. A few stored descriptions stop mid-sentence. Is that something streaming can cause?**

It can. When a Claude API stream is interrupted, the content you have received up to that point may be incomplete, and your code has to handle that partial response. Accumulated text alone is no proof that the message finished.

A complete stream ends with a `message_stop` event, which fires once at the end, and the `message_delta` event before it carries the `stop_reason`. In the TypeScript SDK, `stream.finalMessage()` handles the completion, error and abort states internally, so it is a better place to get the message from than your own accumulator. Decide what your service does with partial text, such as discarding it or marking it as unfinished.